Claude Duet, Anthropic's proactive agent app, can purchase things for a business in the US using Link, Stripe's digital wallet. Claude Duet confirms the item with the user, and Link asks the user to approve the spend. Payment is then made with a virtual card, so the user's real card number isn't shared. Also in the US, Claude Duet can use Shop Pay from Shopify to check out at online stores.